**Q: I set our guest setting to Full access so Claude Tag would have all our workspace connections in the channel we share with a partner company. It still acts limited. What did I miss?**

You didn't miss a step; you hit a cap. A channel shared with another company is a Slack Connect channel, and Claude Tag's access in one never goes above channel-only access. Setting **How should Claude work in channels with guests** to **Full access** does make Claude answer there, but with exactly the same limited access it would have under **Channel only**. In practice, Claude follows the channel's own instructions and gets no connections, repositories or instructions inherited from the workspace or from the **Slack** page in your admin settings. Neither value lifts that limit.